**A workspace missing from `workspace_ids` can still have the federation rule**

Reading a federation rule's `workspace_ids` list doesn't always tell you where the rule is enabled. In one mode, the rule covers every workspace, and the list has no effect on that. Adding or removing an `anthropic_federation_rule_workspace` resource with the Anthropic Terraform provider changes only the list, and so does switching the rule on or off for a workspace outside Terraform. That mode is in force whenever the rule has `applies_to_all_workspaces` set to `true`.